**Q: Drawing an architecture doc for our Claude MCP tunnel trial. Should the box labeled "tunnel stack" include the MCP server?**

Leave it outside the box. In the quickstart for MCP tunnels (a research preview on Claude Platform that lets Claude call a private MCP server), the tunnel stack has exactly two members: the proxy and cloudflared. In Docker Compose these are the `mcp-proxy` and `cloudflared` services.

The MCP server is its own container, running alongside the stack. The quickstart's sample is the `hello-mcp` service. All three are declared in one `docker-compose.yaml`, which makes it easy to mistake them for a three-part stack, so label them as two tunnel containers plus one server next to them.